**Briefing: Epic's outlook for AI in healthcare**

*Speaker:* Seth Hain, SVP of R&D at Epic, the company behind MyChart.
*Setting:* A conversation with Jonathan Dahlberg, head of Anthropic's applied AI team, at Anthropic's "The Briefing: Enterprise Agents," which covered what was ahead for healthcare in 2026.

**Near-term claim.** Hain said he saw "an immediate opportunity for agentic AI to help every patient, clinician, and health system operator." His examples were these:

- Patients could get their medical questions answered in MyChart.
- Clinicians could receive insights at the point of care, based on the conversation in the exam room.
- The back office could see increased automation.

He placed all of these on the same integrated platform.

**Adoption figure.** To show that things were moving quickly, Hain reported that 85% of the organizations Epic works with were already using AI in production. The figure is his, and it describes Epic's customer organizations at the time of the conversation.

**Work beyond the immediate opportunity.** Hain said Epic was building medical event models internally. He defined them as AI trained specifically on real-world health records rather than general web text.

**Observation on scaling.** Epic was seeing scaling laws, the patterns that relate a model's performance to its scale, apply to these medical event models, Hain said. By his account they applied in the same way they apply to natural language models. He added, "There's so much potential here."